**Q: Our Learning Commons connector isn't hooked up. My understanding is that Claude will still differentiate my social studies lesson and just flag that it had no lookup. Is that correct?**

That is correct. If the Learning Commons Knowledge Graph (KG) is not connected for a Social Studies lesson, the `k12-lesson-differentiation` skill in Anthropic's k12-teacher-skills repository tells Claude to proceed from best knowledge. It also requires a disclosure, added as a footer to the teacher plan:

*"Generated without the Learning Commons KG. Standard text, prerequisite grounding, and misconceptions reflect general best practice."*

The footer names three things that were not retrieved from the graph: the text of the standard, the grounding in prerequisite standards, and the misconceptions. This fallback is for the unconnected case only, since the skill treats skipping the KG while it is connected as a critical failure.